When a Zoom Meeting SDK app on Windows finishes with a meeting, it should leave that meeting and release its SDK resources cleanly. Listeners and subscriptions should be removed as the component or the app is torn down. Ahead of a release update, the developer should look again at Zoom's quarterly version enforcement windows. The partner-built Zoom plugin for Claude groups these checks as "Confirm Cleanup + Upgrade Posture" in its "Meeting SDK Windows 5-Minute Preflight Runbook".